# How to Handle Aborts in anthropic-sdk-typescript

Code in the Anthropic SDK for TypeScript may listen on an abort signal that the caller passes in. The repository's CLAUDE.md names leaking through these listeners as a common mistake and sets out the steps below.

**1. Build the listener in its own small function.** A listener on the caller's signal lasts as long as the signal does, and everything its closure captures lasts with it. An arrow function written inline captures the entire enclosing scope, request body and options included, so a long-lived signal prevents all of that from being collected. Write a separate function that receives only what it needs; `_makeAbort` in `src/client.ts` is the model.

**2. Register with `{ once: true }`, and remove the listener yourself too.** The `once` option removes a listener only if the signal actually aborts, so the listener must also be removed when the work finishes.

**3. Throw instead of returning early.** An async function calls:

```ts
signal.throwIfAborted()
```

An async generator is the only kind of function that returns quietly on abort.

**4. Recognize an abort with the helper.** Use `isAbortError(err)` from `src/internal/errors.ts`. An `instanceof` test is not the way to detect one.

**5. Format and log whatever else was caught.** Pass the caught value through `castToError`, or write:

```ts
e instanceof Error ? e.message : String(e)
```

The cast `(e as Error).message` is ruled out. Log output goes through the client's logger, `loggerFor(client)`, and not through `console`.